Two values keep showing up in the `customer_type` column of a craft brewery inventory vendor's coding-assistant report: `api` and `subscription`. The analyst assumes the second group must be colleagues working under their own Claude plans, outside the company account, and drafts a filter to drop those rows.

That reading is wrong. The Claude Code Analytics API, part of the Admin API, tracks only Claude Code usage on the Claude API. Each record it returns describes usage authenticated against your Claude Console organization, and that is equally true for both values:

```json
{ "customer_type": "api" }
{ "customer_type": "subscription" }
```

Dropping the `subscription` rows would therefore remove usage that belongs to the Console organization. Keep both when totaling it. Usage from people who sign in with a Claude subscription plan is attributed to their claude.ai organization and is never returned here. On Claude Platform on AWS, use the **Usage** page in the Claude Console instead.